**I restarted and the same request hung again. What's left to try?**

*So my Claude Tag thread in Slack got stuck, I sent `@Claude !restart`, asked for the same thing, and it stalled a second time. Should I just keep restarting until it goes through?*

When the same request stalls again on the fresh session that `@Claude !restart` created, the next step is to send feedback so that Anthropic can investigate. Send it from the thread where the stall happened. Repeating the command has a cost each time: a restart abandons whatever the session was midway through, with no way to resume it, and a silent session may still be working through a long task.